**No expiry date to report**

Marek's archive-indexing service keeps every job record indefinitely. While wiring it to Claude Code, he hesitates over what expiry to declare, and worries that a number that is too small will make Claude Code abandon a slow job.

His server answers long calls through the tasks extension of the Model Context Protocol (MCP). The extension requires three fields in the task answer: `createdAt`, `lastUpdatedAt` and `ttlMs`. The last one reports, in milliseconds from the task's creation, how long the server keeps the task. It may be `null`, which suits a server with no time limit:

```json
{
  "resultType": "task",
  "taskId": "index-2291",
  "status": "working",
  "createdAt": "2026-10-22T14:03:07Z",
  "lastUpdatedAt": "2026-10-22T14:03:07Z",
  "ttlMs": null
}
```

His worry is unfounded even with a number there, because Claude Code doesn't drop a task when its `ttlMs` has passed.